**Typefully - Social Media Scheduler: An Overview**

Typefully - Social Media Scheduler is an entry on Claude's marketplace, at claude.com/marketplace/plugins/typefully. The entry carries an "Add to Claude" option and summarizes the product in one line: "Social media scheduler for great writing on X (Twitter), LinkedIn, Substack, Threads, Bluesky, and Mastodon."

A social media scheduler is a tool for writing posts and setting when they are published. The listing presents Typefully as the scheduler that top creators and brands use to write, schedule, and publish tweets, threads, and posts across those six platforms. That characterization of its user base is the listing's own claim.

The connection between Claude and Typefully works at the level of the user's Typefully workspace. According to the listing, a user connects once, and from then on Claude can manage every social media account in that workspace. A person whose workspace holds both a LinkedIn account and a Bluesky account, for example, would reach both of them through the same single connection.

Three audiences are named as the people Typefully is purpose-built for, in the listing's wording:

- founders building an audience
- creators trying to post consistently
- marketers running brand accounts

Each group is described by its goal or job: audience growth for founders, regular posting for creators, and brand account management for marketers.